**Comparing the two largest tool families in IDC Quanta**

IDC Quanta, the connector that links Claude to IDC's research library, is presented in its marketplace listing as "the technology intelligence fabric for AI-enabled enterprises." The same listing says that the library is built from more than 15 billion data points and 60+ years of market intelligence. Most of the connector's tools belong to two families, identified by the prefixes `qda` and `techleader`.

| | `qda` | `techleader` |
|---|---|---|
| Tools in the family | 7 | 12 |
| Verbs in the names | execute, export, gather, list | get, list |
| Names using `list` | 4 | 4 |

The `qda` names refer to queries, datasets, libraries, profiles and attribute values. Its list tools are `qda_qda_list_datasets`, `qda_qda_list_libraries`, `qda_qda_list_profiles` and `qda_qda_list_attributes_values`. Alongside them sit `qda_qda_gather_context_for_dataset`, `qda_qda_execute_query` and `qda_qda_export`.

The `techleader` family is organized around markets, products and vendors:

- **Markets:** `techleader_list_market_categories`, `techleader_list_markets`, `techleader_get_market` and `techleader_get_market_requirements`
- **Vendors within a market:** `techleader_get_market_vendor_details` and `techleader_get_market_vendor_ratings`
- **Vendors:** `techleader_list_vendors`, `techleader_get_vendor` and `techleader_get_vendor_info`
- **Products:** `techleader_list_products` and `techleader_get_product`

A twelfth tool, `techleader_get_vst_data`, completes that family.

One naming difference helps in telling the families apart. Every `qda` tool states its prefix twice, as in `qda_qda_export`, while a `techleader` tool states its prefix once and follows it directly with `get` or `list`.